**single-cell-rna-qc: dataset-specific factors**

The single-cell-rna-qc skill in Anthropic's bio-research plugin (knowledge-work-plugins repository) lists "Consider dataset-specific factors" among its best practices for quality control of single-cell RNA-seq data. It explains that some tissues naturally have higher mitochondrial content and names neurons and cardiomyocytes as examples. One of the skill's sample workflows reflects this by giving neurons a looser cutoff on mitochondrial percentage (`pct_counts_mt`) than other cells:

```python
neuron_qc = apply_hard_threshold(adata[neurons], 'pct_counts_mt', 15, operator='>')
other_qc = apply_hard_threshold(adata[other_cells], 'pct_counts_mt', 8, operator='>')
```

Here `adata` is the loaded dataset, and `neurons` and `other_cells` select cells by existing `cell_type` metadata.